A product counsel new to his team knows a policy needs fixing but is unsure what to type to get draft language started.

In the `regulatory-legal` plugin from Anthropic's anthropics/claude-for-legal repository, the `/policy-redraft` skill takes one argument, shown in its hint as `[GAP-ID or gap description]`. He can supply the identifier of a tracked gap or describe the gap in his own words:

```
/policy-redraft [GAP-ID or gap description]
```

Plain requests also fit. The skill's description says to use it when the user says "redraft the policy", "draft the policy fix" or "mark up the policy". It is likewise meant to be used when gap-surfacer, the plugin's step that finds gaps between rules and policies, hands off a gap for drafting.